The Messages API MCP connector and the Claude Managed Agents MCP connector link Claude directly to a Model Context Protocol (MCP) server that is reachable from the internet. An app built on the Messages API uses the first one, and an agent built on Claude Managed Agents uses the second. For such a server, neither needs an MCP tunnel, the Claude Platform research preview feature that gives Claude a path to servers in a private network.